**Describing the vault itself to Claude Platform**

Besides the key's name, Claude Platform asks for two facts about the vault when an Azure Key Vault key is added as a customer-managed encryption key (CMEK) with the Admin API. One is the vault's address, written as a full URI such as `https://<your-vault-name>.vault.azure.net/` with your vault name filled in. The other is the ID of the tenant that the vault belongs to. In the Python SDK, the `provider_config` passed to `client.organization.external_keys.create()` names them `vault_uri` and `tenant_id`.

```python
"vault_uri": "https://<your-vault-name>.vault.azure.net/",
"tenant_id": "<your-tenant-id>",
```